The collections team at a museum queries its catalog through an MCP tunnel in Claude Enterprise. After a token shows up in a shared spreadsheet, the Owner opens the tunnel's page in claude.ai, looks for a **Connect tokens** section, and finds none. A **Beta** badge sits on the page.

Before the standard leak steps, two cases are checked, in this order. First, a tunnel whose page shows a **Beta** badge or a **Beta token**, or lacks a **Connect tokens** section, starts with the response for a research preview tunnel. The museum's tunnel matches, so it begins there. Second, if both a setup token and a connect token could be exposed, or anything else could be (stored keys, a host, an Owner's account), the team checks when to respond to a compromise. The standard steps cover only one kind of exposed token.